`claude-haiku-4-5@20251001` is written in the form that Claude Models on Google Cloud (Google managed) uses for models earlier than Claude 4.6: the Claude API ID, with `@` replacing the hyphen before the snapshot date. Claude Models on Google Cloud (Anthropic managed) leaves the Claude API ID as it is for that same model. Claude 4.6 and later models use their Claude API IDs on both offerings.

```text
Google managed:     claude-haiku-4-5@20251001
Anthropic managed:  claude-haiku-4-5-20251001
```